The `/build-dashboard` skill in Anthropic's Data Analyst plugin (`data`) pairs five Chart.js chart patterns with purposes. A line chart shows time series trends. A bar chart compares categories. A doughnut chart shows composition when there are fewer than 6 categories. A stacked bar shows composition over time. A mixed chart, combining bars and a line, shows volume with a rate overlay.